**Where the security-guidance plugin sits in defense in depth**

The security-guidance plugin is the in-session layer of a Claude Code security stack. It catches common vulnerabilities in code that Claude writes at the earliest point, while the code is still in the editor, and they get fixed in the same session. It offers no guarantee and does not replace later checks. Language-specific rules, supply-chain checks and policy enforcement are things the plugin does not attempt; static analysis and dependency scanners in CI cover them.